Claude Haiku 3.5 (`claude-3-5-haiku-20241022`) was retired on the Claude API on February 19, 2026, and requests to it there return an error. At the time of that retirement the model remained available on Amazon Bedrock and Google Cloud. Anthropic recommends upgrading to Claude Haiku 4.5. Researchers can request ongoing access through the External Researcher Access Program.